Before handing her weather server to coworkers, a QA engineer named Yuki wants proof from the command line that it responds to both newer and older apps. Her first quick check passed, but she isn't sure which kind of client it imitated.

The MCP Inspector CLI, a command-line tool for exercising Model Context Protocol servers, defaults to the `legacy` protocol era, which exercises only the 2025-era handshake. A default run therefore says nothing about 2026-07-28 clients. To check those, Yuki lists the tools in the `modern` era, then repeats the command for `legacy`:

```bash
npx @modelcontextprotocol/inspector --cli node build/index.js --protocol-era modern --method tools/list
npx @modelcontextprotocol/inspector --cli node build/index.js --protocol-era legacy --method tools/list
```

`build/index.js` is the built TypeScript server. For the tutorial's weather server, both runs list `get_alerts` and `get_forecast`.